**I sent `"default"` and got "Input should be a valid array." Which values work?**

*My Claude API requests use the `server-side-fallback-2026-06-01` beta, which I believed was current.*

That older beta explains the error. Server-side fallback, which retries refused requests on another model, rejects `"default"` under `server-side-fallback-2026-06-01` with this 400 `invalid_request_error`:

```text
fallbacks: Input should be a valid array
```

Switch to `server-side-fallback-2026-07-01`, or replace `"default"` with a list.

You'll see the identical message if `fallbacks` holds some other string. The field accepts two forms: the string `"default"` or a list of entries. A bare model name as a string, for example, isn't one of them.